**Exam question with model answer: a coding assistant and a fraud check**

**Question.** A company offers Enterprise Frontier Safeguards (EFS) on Claude Platform to its own customers (end customers) through two offerings. In the coding assistant, people ask for anything and receive the code Claude writes. In the fraud check, people make a purchase and see "approved" or "declined." A new end customer isn't eligible for EFS. What can the company offer?

**Model answer.**

*Classify first.* A developer serving end customers with EFS, or with zero data retention (ZDR) on certain models, starts by classifying each offering, since the result determines which end customers it can serve and how many user profiles are needed. The coding assistant leaves instructions and output open-ended, so it is promptable. The fraud check limits both, so it is non-promptable.

*Coding assistant.* Its end customers decide what Claude is used for and have something close to general API access. For that reason each of them has to be eligible for EFS at the point when they're first served with EFS, and the same rule holds for ZDR. The new customer can't get the coding assistant with EFS. The company can still serve them with standard data retention and human review, as described for covered models.

*Fraud check.* Here the product determines what Claude can be used for. On Claude Platform, EFS lets a non-promptable offering serve all of its end customers, so the new customer can be served.

*Exception needed for full marks.* End customers of the fraud check who store their own safety data and review their own Safety Cases do have to be eligible.